# Checklist: distributing a Claude Agent SDK for TypeScript application to many machines

**Confirm the peer dependencies.** `@anthropic-ai/sdk` and `@modelcontextprotocol/sdk` became `peerDependencies` in 0.3.143. Both are bundled, so the change had no effect at runtime, and npm, bun and pnpm install them on their own. The exception is yarn classic, where both should be added by hand for full TypeScript type resolution.

**Extract the binary in compiled Bun builds.** An application built with `bun build --compile` can use `@anthropic-ai/claude-agent-sdk/extract`, an export added in 0.3.144. Import the platform native binary using `with { type: 'file' }`, then call `extractFromBunfs(binPath)`, which copies the binary out of the compiled executable's virtual filesystem. The result becomes the value of `options.pathToClaudeCodeExecutable`.

**Inspect each machine's effective settings.** `resolveSettings()` shows the merged result and does so without spawning the Claude CLI. It reads MDM (mobile device management) configuration from plist, HKLM and HKCU, for parity with what the CLI does at startup. Version 0.2.136 added the function as alpha.

**Know what leaves the cacheable system prompt.** Users and machines differ in their memory directory path and environment values. With `excludeDynamicSections`, version 0.2.119 limited relocation to exactly those items: the per-user memory directory path and the per-machine environment values go into the first user message. Auto-memory instructions that are static remain in the cacheable system-prompt block.